An in-house lawyer at a game studio has had a copyright complaint analyzed, and the analysis says to push back. His marketing lead asks why the formal reply is not already drafted.

The answer lies in how the `/ip-legal:takedown` skill, from the ip-legal plugin in Anthropic's anthropics/claude-for-legal repository, links its modes. The `--respond` mode triages an incoming DMCA takedown and writes a triage memo with a recommendation. When that recommendation is a counter-notice, the work chains into:

```
/ip-legal:takedown --counter
```

The handoff has two conditions. The triage memo must have been reviewed, and the decision to counter must have been made deliberately. The skill describes a counter-notice as a sworn statement that consents to federal jurisdiction and as the step before litigation. The lawyer therefore reviews the memo, decides, and only then moves to `--counter`.